An IT administrator at a design agency, Tomasz, scripts his company's Anthropic organization chores with hand-built HTTP requests, because his installed Python library, version 1.0.0, offers no methods for them. He would rather call everything through one client.

Upgrading the Anthropic Python SDK solves this. Version 1.1.0, released on 2026-08-26, added support for Organization API endpoints. Those endpoints were later reported as generally available in version 1.10.0 (2026-09-30).

Two more additions arrived in 1.1.0. It added `updates`, a new thinking display mode that was released as a beta, and it added `anthropic-beta` values that had been missing from the SDK. Tomasz therefore sets 1.1.0 as his minimum version for the Organization API endpoints, and a colleague who wants to try the beta `updates` thinking display mode needs the same minimum.